`--mbe` is a method flag of the `session` skill in the law-student plugin of Anthropic's claude-for-legal repository, and it is the default for bar prep subjects. It loads the `bar-prep-questions` skill and runs N questions, the number the student asked for, in the style of the MBE (Multistate Bar Examination). It applies the instructions under that skill's `## Jurisdiction handling` heading and labels each question either `[UBE/majority]` or `[state-specific]`.